**Q: Is there a way to let Claude know how many tokens it has for a job, so it economizes on its own instead of getting cut off?**

Yes. That is a task budget on the Claude API: a token budget that Claude can see and pace itself against while it works. Because the model adjusts how it spends, this is the budget control that lowers cost per task. Session budgets and spend limits only cap the damage.

A task budget is advisory. It steers Claude and does not stop it, so measure actual token use on your own workload to verify adherence. Tighter budgets also trade away some pass rate. Task budgets are in beta, have a streaming requirement, and are not available on every current model.